After years inside a full IDE, an integrated development environment that combines an editor with code analysis tools, Tomás started doing his TypeScript work with Claude Code. He worried about losing the navigation and error checking he relied on every day. The TypeScript LSP plugin is built for that gap. According to its listing in the claude.com marketplace, the plugin's language server integration provides "the same code intelligence features you'd expect from a full IDE." That comparison is the listing's own claim. The features it names are go-to-definition, find references, and real-time error checking across the whole project, which are the kinds of tools Tomás used in his old editor.